**How long should a dream take in Claude Managed Agents, and how do I know when it's done? My create call came back instantly with `pending`.**

An instant `pending` is normal. A dream, the research-preview Managed Agents job that rebuilds a memory store from past session transcripts, runs asynchronously. Expect minutes to a few hours, with the number of input transcripts driving the duration. To follow it, retrieve the dream by ID in a loop. With the Python SDK, where `dream` is the object returned by `client.beta.dreams.create`:

```python
while dream.status in ("pending", "running"):
    time.sleep(10)
    dream = client.beta.dreams.retrieve(dream.id)
    print(f"status={dream.status} input_tokens={dream.usage.input_tokens}")
```

The loop exits once the status leaves `pending` and `running`, and `dream.usage.input_tokens` shows token use along the way.